An overnight stoppage on a press has put a customer order at risk, and the scheduler at a metal stamping shop wants a workable suggestion without having the whole day's plan torn up.

The `daily-production-report` skill in the Claude for Manufacturing plugin handles this one problem at a time. For each significant exception in the morning production report, it drafts one specific reschedule or changeover move and traces that move's consequences. It never returns a re-optimised day.

The move is drafted, not applied. The skill writes nothing to any system of record, so the shop's schedule stays unchanged and the scheduler decides whether to act. In the report's sequence, the drafted move follows the list of exceptions, where each one is shown with its impact on a commitment.